**Q: How does the file-editing tool in Managed Agents cope when the text to change shows up several times in a file?**

By default it requires a unique match. The `edit` tool of the `agent_toolset_20260401` toolset in Anthropic's beta Managed Agents API performs a string replacement: `file_path` names the file to edit, `old_string` is the substring to find and replace, and `new_string` is the replacement text. The `old_string` value must occur exactly once unless the optional boolean `replace_all` is true, in which case every occurrence is replaced.

This input changes every instance of one word in a file:

```json
{
  "file_path": "notes.txt",
  "old_string": "colour",
  "new_string": "color",
  "replace_all": true
}
```